**MCP task results in cloud sessions and claude.ai chats**

MCP tasks, the long-running tool calls that a Model Context Protocol server carries out as jobs, don't require you to stay in a Claude Code cloud session or claude.ai chat. Once the task completes or fails, Claude usually collects the result without being asked, and this includes a session that stopped for inactivity. Pickup is usual rather than certain. If you come back and find no result, send a message, which makes Claude Code check the task again.